Nadia is a graduate student who uses the official Model Context Protocol (MCP) Registry in a side project and would like to follow its development. So far she has been guessing at who is in charge from commit histories. The MCP Registry Working Group, which builds and maintains the registry, is led by Radoslav Dimitrov of Stacklok (GitHub handle @rdimitrov), who became sole Lead on 2026-07-30. The group holds a working session every week that lasts 30 minutes and covers technical discussion, triage, and proposal review. Its Discord channel is `#registry-dev`, which gives Nadia a place to follow the conversation. The code for the registry service lives in the modelcontextprotocol/registry repository on GitHub.